**Q: I figured `"cacheScope": "private"` on an MCP tool list means I'm not allowed to cache it at all. Correct?**

Not quite: caching is allowed, but sharing is restricted. In the Model Context Protocol (MCP) 2026-07-28 schema, when a `ListToolsResult` (the result of `tools/list`) has `cacheScope` set to `"private"`, the response MAY be cached and reused only within the same authorization context.

The hard limit is that caches MUST NOT be shared across authorization contexts. For example, a different access token requires a different cache. If your client makes requests under two access tokens, a private tool list fetched with the first token can be reused for later work under that token, but it cannot be served for the second token.